Volunteers contribute code to a birdwatching-sightings app, and no two submissions look alike. The lead developer tried scripting an inspection for Claude line by line, but the script never matched the code that arrived.

This task calls for high freedom in an Agent Skill on Claude Platform. High freedom means text-based instructions that give general direction and trust Claude to find the best route. It applies when multiple approaches are valid, when decisions depend on context, or when heuristics guide the approach. In a code review, context determines the best approach, so four plain steps are enough:

```markdown
## Code review process

1. Analyze the code structure and organization
2. Check for potential bugs or edge cases
3. Suggest improvements for readability and maintainability
4. Verify adherence to project conventions
```